**Comparison: scope actions for four Zoom Events resources**

Zoom Events OAuth scopes carry an action such as `read`, `write`, `update` or `delete`, and resources differ in which actions they have. This comparison follows the granular scopes reference of the partner-built Zoom plugin for Claude, found in Anthropic's knowledge-work-plugins GitHub repository. Each scope in the table also has a form ending in `:admin`.

| Resource | Read | Write | Update | Delete |
|---|---|---|---|---|
| Speakers | `zoom_events:read:list_speakers`, `zoom_events:read:speaker` | `zoom_events:write:speaker` | `zoom_events:update:speaker` | `zoom_events:delete:speaker` |
| Hub hosts | `zoom_events:read:list_hub_hosts` | `zoom_events:write:hub_host` | None listed | `zoom_events:delete:hub_host` |
| Session reservations | `zoom_events:read:list_session_reservations` | `zoom_events:write:session_reservations` | None listed | `zoom_events:delete:session_reservations` |
| Session livestream configuration | `zoom_events:read:session_livestream_config` | None listed | `zoom_events:update:session_livestream_config` | None listed |

Speakers have the fullest set of the four, with endpoints to list, get, create, update and delete. Hub hosts and session reservations each have three endpoints: hosts are listed, created and removed, and reservations are listed, added and deleted. A session's livestream configuration has two, one to get it and one to update it.

The resource names differ in number. Creating and removing a hub host use the singular `hub_host`, while adding and deleting reservations use the plural `session_reservations`.

Besides its host endpoints, the Hubs group contains two more list endpoints. Listing hubs uses `zoom_events:read:list_hubs`, and listing hub videos uses `zoom_events:read:list_hub_videos`, again with `:admin` forms.